**I expected to pass skills each time I start a session in Claude Managed Agents. Using TypeScript, where do they really go?**

Attached skills belong to the agent definition, not to the session call. You set them once in `agents.create()`, next to `name`, `model` and `system`:

```ts
const agent = await client.beta.agents.create({
  name: "Financial Agent",
  model: "claude-opus-5-6",
  system: "You are a financial analysis agent.",
  skills: [
    { type: "anthropic", skill_id: "xlsx" },
    { type: "custom", skill_id: "skill_abc123", version: "latest" },
  ],
});
```

The first entry references Anthropic's pre-built Excel skill by name. The second references a custom skill by its Skills API ID. The call sits under `client.beta`, and agent creation uses the `managed-agents-2026-04-01` beta. The other route for skills is a GitHub repository mounted on a cloud-sandbox session.